A genealogy site bundles family letters into batches, each sized a while ago to fit comfortably on Claude Opus 4.5. Ahead of an upgrade to Claude Mythos 5.1, the team intends to keep the batch sizes and the cost forecast as they are.

Neither should carry over. Claude Fable 5, 5.1 and 5.2 and Claude Mythos 5, 5.1 and 5.2 use the tokenizer introduced with Claude Opus 4.7, and usage and billing on them reflect that tokenizer's counts. The same text comes out roughly 30 percent higher than on models before Claude Opus 4.7, with the exact rise depending on content. Old counts therefore understate cost and can make an oversized batch look like it fits the context window.

The team should recount each batch through the Claude token counting endpoint, `messages/count_tokens`, passing `"claude-mythos-5-1"` as `model`, and rebuild both plans from the new `input_tokens` values.